**Troubleshooting Claude Code: surprises about models and context windows**

*A Claude model with a 1M window compacts to stay within 200K.* Check whether `CLAUDE_CODE_DISABLE_1M_CONTEXT` is set. Claude Code 2.1.223 (August 6, 2026) changed that variable to hold every Claude model with a native 1M window to 200K through auto-compaction. Before that it covered only a fixed list of models. The release also added a startup warning for the opposite case, when auto-compaction isn't holding the session to 200K.

*A session on an unfamiliar model ID now stays inside a fixed window.* Also in 2.1.223, auto-compact began keeping sessions on unrecognized model IDs within the assumed context window instead of letting them grow beyond it. This variable brings back the earlier behavior:

```
CLAUDE_CODE_DISABLE_UNKNOWN_MODEL_WINDOW_ENFORCEMENT=1
```

*A subagent ran on a different model than requested.* When the requested subagent model is restricted, the parent model runs instead. Version 2.1.223 added a warning for this, covering workflow agents, forked skills, slash commands and resumed background agents.

*The Gateway answers with a 400.* Inspect the type of the `model` field. Version 2.1.221 (August 4, 2026) changed validation so that non-string values were rejected with a 400 rather than forwarded.

*Prompts were written for an older model.* The `claude-api` skill gained a `prompt-audit` subcommand in 2.1.221, which audits prompts and tool descriptions for patterns written for older models.